Browser use, the `browser_toolset_20260801` client toolset that lets Claude operate a browser run by the developer's application, has stable status on every platform that lists it. Those platforms are the Claude API, Amazon Bedrock, Amazon Bedrock's bedrock-runtime, Claude Platform on AWS, Claude Models on Google Cloud in both its Anthropic managed and Google managed forms, and Microsoft Foundry.